**Choosing an extension for the Chat SDK × Claude Managed Agents analyst**

The `CLAUDE.md` of the `managed-agents/chat-sdk` quickstart in anthropics/claude-quickstarts has Claude offer extensions only once the base research bot works, after it has invoked the `/claude-api` skill for SDK reference and walked the user through `./skill.md`. Claude is to ask which extensions the user wants, if any, and then edit `setup/agent-config.ts`, `setup/create-agent.ts` and/or `src/managed-agents.ts`.

**To have drafts challenged,** add a multiagent red-team pass. A second reviewer agent with no tools joins the analyst's roster and critiques every draft brief in a session thread:

```
multiagent: {type: "coordinator", agents: [...]}
```

Its handoff events, `session.thread_created` and `agent.thread_message_sent/received`, come in on the stream that the bridge already reads, so the activity feed can display them.

**To keep the user's interests and past briefs across sessions,** attach a memory store on `sessions.create`:

```
resources: [{type: "memory_store", ...}]
```

**To study an open-source repository from the inside,** mount it:

```
resources: [{type: "github_repository", ...}]
```

**To grade each brief against a rubric before it sends,** use outcomes, with a `user.define_outcome` event in place of `user.message`.

**To reach external data,** wire in an MCP server. Set `mcp_servers` and `mcp_toolset` on the agent, put credentials in a vault, and pass `vault_ids` on the session.

**To give the analyst bash,** build an approval surface first. The tool is disabled because the agent reads untrusted web pages.

Exact shapes for these come from the `/claude-api` skill's `shared/managed-agents-*.md` docs.